An observatory on an Enterprise plan gives its astronomers a custom role, and they want Claude Science to crunch survey data on the site's cluster. The administrator has to pick permissions for the role, and the list differs by connection type.

To use a server, lab machine, or cluster with remote control, the role needs **Claude Code**, **Claude Code cloud sessions**, **Claude Code remote control**, and **Computer access**.

Over SSH, each permission serves a purpose. **Claude Code** and **Computer access** let members use **Add compute**, the option for connecting a machine. **Local code execution** lets them run Claude Science code. **Connect to SSH hosts** is needed only if the organization had the standalone Claude Science app turned on.

These role permissions come on top of the settings an Owner chooses in **Organization settings > Claude Science**.